**My impression was that the Anthropic Economic Index plugin only slices data by location, with nothing about jobs or the work people do. Right?**

That's mistaken. The Anthropic Economic Index tracks Claude usage across occupations and tasks as well as countries, and the plugin has two tools for that side of the data. `econ_index_get_occupation_usage` is the one for occupations, and `econ_index_list_top_work_tasks` is the one for work tasks. They match the occupation and task breakdowns that the plugin's marketplace listing offers alongside its country, subregion, and regional views. As with the rest of the plugin, they are read-only queries against a public dataset measured from Claude conversations.